"Encrypted end to end, invisible to everything on the way" reads the draft launch note for a toy maker's new Claude tool for prototype specs. The developer checking the note has to correct that line.

An MCP tunnel in Claude Enterprise encrypts the hop from Anthropic to the company's proxy, and its TLS session protects nothing beyond that hop. The first hop, between a member's app and Anthropic, runs through Anthropic's content delivery network (CDN) like any other Claude request or response. There the CDN can read tool arguments and results.

The CDN can also read a credential that the company sends to Anthropic, for example a token for its MCP (Model Context Protocol) server or an OAuth client secret. An accurate note says the tunnel protects payloads between Anthropic and the proxy.